How to evaluate an agent, along with techniques for architecture, latency, and cost, are the topics a developer of commerce agents on Claude can find walked through in one guide. It is the companion guide to the commerce agents blueprint, which Anthropic announced on Sep 2, 2026 as a working reference for shopping agents (acting for customers) and merchant agents (acting for stores).